While working in other iPhone apps, a bicycle mechanic often wants Claude to look at a worn part. She would like a button in the panel she swipes open. The "Analyze Photo with Claude" control in Claude for iOS (iOS 18 and above) sends images to Claude for analysis from Control Center.

1. Open Control Center. Swipe down from the top-right corner on iPhones with Face ID, or swipe up from the bottom on iPhones with a Home button.
2. Tap the Add button (plus sign) at the top left.
3. Tap "Add a Control" at the bottom of the screen to open the controls gallery.
4. Find and tap "Analyze Photo with Claude".
5. Drag the control to a preferred position if wanted.
6. Close Control Center by swiping up from the bottom center of the screen.